A maintenance planner is gathering files ahead of the next machine failure. His plant works mostly from exported spreadsheets, and he wants to know which ones can replace a live link.

The breakdown-diagnosis skill in Claude for Manufacturing lists where each input comes from. The asset record and specs come from the CMMS (maintenance management system) connector, or else the asset register export. Maintenance history and close-out notes come from the connector, or else the maintenance export. The current PM (preventive maintenance) plan is listed as coming only from the CMMS connector.

The sensor window is a CSV historian export to Microsoft 365 (M365), scheduled or on-demand. The manufacturer's manual is a PDF in the M365 document library. Production context, meaning what was running, comes from `data-consolidate` output or a direct MES (manufacturing execution system) export.